Getting the user's approval for every destructive call is worth considering whenever a local MCP server includes tools that write or delete. One way is elicitation, which has its own reference file in the `build-mcp-server` skill. Another is a confirmation widget of the kind covered by the `build-mcp-app` skill. The suggestion is offered as something to consider, and it comes from `local-security.md`, the security reference of the `build-mcpb` skill in Anthropic's `mcp-server-dev` plugin.